A logistics company's developer copies a list of Claude savings ideas from a friend whose startup calls Anthropic directly. His own shipment-tracking service reaches Claude through Bedrock, and he is unsure whether the list carries over.

It may carry over only in part, because feature availability varies by platform. For that reason the `/claude-api cost-optimize` workflow establishes the target platform as part of its scope, before ranking any cost lever (a change that lowers spend). The platforms it distinguishes are:

- the first-party Anthropic API
- Claude Platform on AWS
- Claude Models on Google Cloud (Anthropic managed)
- Bedrock
- Vertex
- Foundry

The platform acts as a filter on which levers are on the table at all. The workflow reads it from the request and repository if they show it, and asks the developer if they do not. Claude Platform on AWS and Bedrock are separate entries, so "we run on AWS" needs narrowing.